**Clearing outdated settings from an inherited script**

Noor took over a colleague's ticket-triage agent and is checking whether its configuration relies on anything outdated. The options object sets `max_thinking_tokens` and `debug_stderr`.

Both fields of `ClaudeAgentOptions` are deprecated in the Python Agent SDK. `max_thinking_tokens` (an integer, default `None`) gives way to `thinking`, which takes a `ThinkingConfig` value and also defaults to `None`. `debug_stderr`, which defaults to `sys.stderr`, is deprecated as well. A separate field named `stderr` is not marked deprecated. It accepts a callback of type `Callable[[str], None]`, meaning a function that receives one string and returns nothing, and it defaults to `None`. Noor drops the two old fields, moves the reasoning setting to `thinking`, and registers a small logging function.

```python
from claude_agent_sdk import ClaudeAgentOptions


def log_stderr(text: str) -> None:
    print(f"[stderr] {text}")


options = ClaudeAgentOptions(stderr=log_stderr)
```